A beekeeping advisor in Python, running on `claude-sonnet-5-5`, follows one apiary through hours of hive-inspection notes. Its developer began writing a wrapper that remembers the last reply's ID and works out which messages are new.

The thread helper in the Claude SDKs already does that job. It drives message threads, a beta that keeps a conversation on the server for a short time. The helper sends the first turn as a create request with the full conversation, `system`, and `tools`:

```json
"thread": {"type": "create"}
```

Every later turn is a continue request that holds only the new messages and omits `system` and `tools`:

```json
"thread": {"type": "continue", "previous_message_id": "<previous id>"}
```

The helper also attaches the `message-threads-2026-08-12` beta header to each request that uses the thread. The beta runs on the Claude API, Claude Platform on AWS, Claude Models on Google Cloud (Anthropic managed), and Microsoft Foundry.